**`role_ids`: array of strings or `null`**

The `role_ids` field of an `RBACGroup` object in the Claude API holds either an array of strings (RBAC Role IDs) or `null`. A `null` value means that role data was temporarily unavailable, which is different from an empty list of roles. Retrying is the way to tell the two cases apart. The RBAC Groups API is available to Claude Enterprise organizations only.

```json
{
  "role_ids": null
}
```